**How tight can I make a Claude API federation rule for a single IAM role? It's for one EC2 workload using STS tokens.**

Two layers are available in the `match` block of a Workload Identity Federation (WIF) rule. First, set `subject_prefix` to the role's complete ARN and omit the trailing `*`, which stops other roles in the account from matching:

```json
"subject_prefix": "arn:aws:iam::<account>:role/<role-name>"
```

Second, pin the AWS account ID. The token has a claim named `https://sts.amazonaws.com/` that contains an `aws_account` field, and you can match that field with a CEL `condition`. The condition is a second check, protecting you if the prefix turns out to be misconfigured.